A language-learning app's company has a Claude organization that stores its data outside the US. A deployment job that adds a plugin to Claude's Slack configuration got a `503`. The job treats that status as temporary, and it has been backing off and retrying for hours.

No retry will succeed. In the Claude Tag API (beta, Claude Enterprise organizations only), an organization that stores its data outside the US gets `503` on every try when a request adds to a Bundle. A Bundle holds the repositories, plugins, credentials, and domain entries in question.

The job should stop retrying and report the restriction. Requests that only remove are allowed for this kind of organization, while one that adds and removes together is refused whole. Anything removed might be impossible to add back. The team's Anthropic account team can explain which changes are open to them.